**Python 3.7 support in the Anthropic Python SDK**

Python 3.7 stopped being supported by the Anthropic Python SDK in version 0.39.0, released on 2024-11-04. That release also added a new Haiku model and, as a breaking change, removed the legacy `client.count_tokens()` and `client.get_tokenizer()` methods. The release before the drop was version 0.38.0, dated 2024-11-01.